**Q: When I group plugin activity by user, do the counts on each row still show the plugin's overall totals?**

No, the counts are scoped to the row's cut. In the Claude platform's beta organization Analytics API, grouping `BetaAnalyticsPluginActivity` with `group_by[]=user_id` makes each row one (plugin, user) pair. Grouping by `rbac_group_id` gives (plugin, group) rows, and grouping by `product` gives (plugin, product) rows. The flat `user_id`, `rbac_group_id` or `product` key on the row carries the cut, and the counts cover that cut alone. One limit applies to the product dimension: on this endpoint the only products are `cowork`, `claude_code` and `chat_cowork_unified`.